Besides its warnings and confirmations, the pre-delivery gate in the ip-legal plugin's `cease-desist` skill (Anthropic's claude-for-legal repository) displays three matter-specific fields. The first is the approver, taken from the cease-and-desist (C&D) row of the approval matrix in the user's practice profile. The second lists any automatic escalations that the matter triggers, such as a customer, a bigger counterparty, a patent matter or a press-attracting matter. The third is the parallel-path status for marketplace conduct: filed, queued, declined, or "Not applicable" if the conduct is not on a marketplace.